A trivia-night scoring app reaches Claude through a cloud platform from PHP. Its developer wants stored answers for repeat questions and a second try under rules of their own, but worries that resending an edited request will leave its signature stale.

Middleware in the Anthropic PHP SDK covers both goals. A middleware is code that wraps each HTTP request, and it receives `$next`, which runs the remaining chain and sends the request. The number of calls to `$next` sets the outcome:

- **No call:** the middleware returns its own response, such as a cached one.
- **One call:** the request is forwarded.
- **Several calls:** follow-up requests go out, such as a custom retry.

Stale signatures are not a problem. The SDK refreshes access tokens and signs or authorizes cloud-platform requests inside the innermost `$next`. Signing therefore follows any edit the middleware made, and it is repeated on every call to `$next`.